# Troubleshooting Claude API request bodies: limits and model-dependent settings

Work through these checks when a Claude API request body misbehaves. Every parameter below is accepted by the beta `POST /v1/messages/count_tokens` endpoint.

**A 400 error appears when creating a message that ends with an `assistant` turn.**
That pattern is prefill, in which the response continues from your partial text, such as `{"role": "assistant", "content": "The best answer is ("}`. Models without prefill support return a 400 error for it. Remove the partial `assistant` message or switch to a model that supports prefill.

**The request lists many MCP servers.**
`mcp_servers` names the MCP (Model Context Protocol) servers to use in the request, and its maximum is 20 items. Trim a longer list.

**`speed` is `"fast"`.**
The parameter has two values, `"standard"` and `"fast"`, and the second enables high output-tokens-per-second inference. Some models need the `fast-mode-2026-02-01` beta header for `"fast"`, so confirm whether yours is one of them.

**The thinking configuration looks suspect.**
With `{"type": "enabled"}`, which is manual extended thinking, `budget_tokens` has to be 1,024 or more. With `{"type": "adaptive"}`, Claude chooses when and how much to think. The accepted `type` values vary by model, as does the behavior when `thinking` is left out. Thinking tokens also count toward the `max_tokens` limit.

**Both `context_management` and `compaction` are present.**
They cannot be used together. `context_management` controls how Claude handles context over multiple requests, such as whether to clear function results, while `compaction` requests a summary of the conversation. Keep one of them.